**Who can replace the binaries in Claude Code's sandbox**

A project's settings cannot swap out the sandbox's ripgrep binary, following a change in Claude Code 2.1.232 on August 13, 2026. Only user, managed and `--settings` settings are honored for that key, `sandbox.ripgrep`. Overrides pushed by server-managed settings also gained a check in that release: the managed settings approval dialog began asking for approval of `sandbox.ripgrep`, `sandbox.socatPath` and `sandbox.bwrapPath`.